**Design note: where deleted items go in the Microsoft 365 connector**

Several write tools in Claude's Microsoft 365 connector remove things. For mail and files, the deletion tools move an item to a holding place. The permissions below apply to work or school accounts in organizations that have enabled write tools.

**Mail.** `outlook_trash_thread` moves a conversation to Deleted Items, `outlook_batch_delete_messages` moves multiple messages there, and `outlook_delete_draft` does the same for a draft. `outlook_untrash_thread` restores a conversation from Deleted Items. All four require Mail.ReadWrite, which also covers creating drafts (`outlook_create_draft`, `outlook_create_reply_draft`, `outlook_create_reply_all_draft`), editing them (`outlook_update_draft`), and adding or removing categories on messages (`outlook_modify_labels`, `outlook_modify_thread_labels`, `outlook_batch_modify_labels`).

**Files.** `sharepoint_delete_item` sends a file or folder to the recycle bin rather than deleting it permanently, and a folder's contents go with it. It requires Files.ReadWrite.All, as do `sharepoint_upload_file`, `sharepoint_update_file`, `sharepoint_create_folder`, `sharepoint_rename_item`, `sharepoint_move_item` and `sharepoint_copy_item`. Because OneDrive for Business keeps its files in a SharePoint library, these seven tools cover OneDrive too, wherever the user already has edit access.

**Mailbox settings.** Two more removal tools act on configuration and need MailboxSettings.ReadWrite: `outlook_delete_label` removes a category from the master list, and `outlook_delete_filter` deletes an inbox rule. Their counterparts under the same permission are `outlook_create_label`, `outlook_update_label` (rename or recolor) and `outlook_create_filter`. `outlook_set_vacation`, which sets the out-of-office automatic reply, belongs to this group as well.

Taking a category off one message is therefore a Mail.ReadWrite action, whereas removing that category from the master list is a MailboxSettings.ReadWrite action.